`computer_20251124` is a computer use tool that Claude Sonnet 5.5 accepts on Amazon Bedrock and that Claude Sonnet 5.6 refuses with a 400 error. On the newer model, computer use requires the toolset instead. An application that still declares this tool has two jobs when it migrates: moving to the `computer_toolset_20260801` toolset, and updating its agent loop to go with it.